# Controlling the web_fetch tool in the anthropic_beta_agent resource

The Anthropic Terraform provider, which is public beta software, manages a Claude Managed Agents agent through its `anthropic_beta_agent` resource. Among the settings for the agent's web_fetch tool, found under `tools.agent_toolset_20260401.configs.web_fetch`, two blocks answer two separate questions. One concerns approval of a tool call, and the other concerns where a fetchable URL may come from.

Approval is the job of `permission_policy`. This block controls whether calls to web_fetch are auto-approved or require confirmation. It offers three optional attributes, named `always_allow`, `always_ask` and `auto`, and the resource schema lists no nested fields under any of the three.

The origin of URLs is the job of `url_sources`. This block decides which sources contribute URLs that web_fetch may fetch, and leaving it out allows every source. It has three optional attributes, `client_tool_results`, `server_tool_results` and `user_input`, and each of them defaults to "all". The first covers results returned by custom tools.

The second, `server_tool_results`, covers results from the web_search and web_fetch tools themselves. It can be "all", "none", or a list in one of two forms: an `only` list of the tools whose results contribute, or an `except` list of the tools whose results do not. Any name placed in such a list has to be "web_search" or "web_fetch".

The third, `user_input`, is simpler. It decides whether URLs that appear in the text of user messages may be fetched. Its only settings are "all", which is the default, and "none"; it takes no `only` or `except` list.